**How Claude Code learns which model is behind an application inference profile**

Picking the right request shape on Amazon Bedrock depends on knowing which foundation model will receive the request. If you point Claude Code at an application inference profile ARN, it finds the profile's backing foundation model through a lookup and chooses the shape for that model. The IAM action that permits this lookup is `bedrock:GetInferenceProfile`, and the Claude Code policy grants it on resources that include `arn:aws:bedrock:*:*:application-inference-profile/*`.